**Coming from a crontab: mapping old habits onto Claude Managed Agents scheduled deployments**

Developers who start agent sessions from their own cron job can hand the timing to the platform. In Managed Agents (beta, header `anthropic-beta: managed-agents-2026-04-01`), a scheduled deployment runs an agent on a recurring cron schedule, and every firing creates a session. Familiar crontab habits translate as follows.

**Adding a line.** Create the deployment with `POST /v1/deployments` (CreateDeployment). Its ID starts with `depl_`, and that ID fills the `{deployment_id}` slot in later calls.

**Editing a line.** Send `POST /v1/deployments/{deployment_id}` (UpdateDeployment) to change the configuration of the existing deployment.

**Commenting a line out.** Use `POST /v1/deployments/{deployment_id}/pause`, which suppresses scheduled triggers and is reversible. Manual runs stay allowed during the pause.

**Uncommenting it.** Use `POST /v1/deployments/{deployment_id}/unpause`. The schedule picks up at the next occurrence, and the occurrences that fell inside the pause are not backfilled.

**Removing a line for good.** The closest match is `POST /v1/deployments/{deployment_id}/archive`. Archiving is terminal: the schedule stops and the deployment becomes immutable, so it cannot be reconfigured afterwards. If there is any chance that the job will return, pause the deployment instead.

**Reading the cron log.** Each trigger attempt writes one `deployment_run` record, whose ID starts with `drun_`. The prefixes separate the two levels: `depl_` names the standing schedule, and `drun_` names a single attempt to fire it.